**Claude Opus 4.7 to Claude Opus 4.8: any measured gain for coding work?**

The measured gain was in cost. On Anthropic's SWE-bench Pro subset, counted over 478 problems, Claude Opus 4.8 solved the same share of tasks as Claude Opus 4.7 and cost 14% less per solved task. Both models ran at their shipped defaults, one run each, in the same harness and organization, and costs were priced as a customer is billed. For a coding workload that resembles this benchmark, those figures point to a level solve rate with a smaller bill for each success. The subset was chosen for compatibility with Anthropic's evaluation harness, so these scores do not line up with the public SWE-bench Pro leaderboard.